On a Message Batch, the `anthropic-user-profile-id` header covers the whole batch: the Claude API applies that one `uprof_` user profile ID to every request inside it. Each batch should therefore contain requests for a single end customer only. Work for another customer goes into a separate batch sent with that customer's ID in the header.